**Access that survives a tenant admin's removal**

Taking someone off the tenant administrator list in Claude for Government ends their access to the tenant admin portal, but it leaves something else running. Credentials that the person made or received remain usable afterward, and revoking them is a separate action. The credentials in question are admin API keys, and only revocation stops them from working.